**I've been estimating prompt size by dividing the character count by four. Does the Claude Java SDK have something better for `claude-opus-5-6`?**

It does: the client has a token counting call, so you can drop the estimate. Build a `MessageCountTokensParams` with the model name and your messages, pass it to `client.messages().countTokens(...)`, and call `.inputTokens()` on the result. The count arrives as a `long`.

```java
import com.anthropic.models.messages.MessageCountTokensParams;

long tokens = client.messages().countTokens(
    MessageCountTokensParams.builder()
        .model("claude-opus-5-6")
        .addUserMessage("Hello")
        .build()
).inputTokens();
```

Note the parameter type. Counting uses `MessageCountTokensParams`, a separate class from the `MessageCreateParams` that you pass to `client.messages().create(...)`. Replace `"Hello"` with the user message whose input tokens you want to measure.